**The Session Join Pattern for the Zoom Video SDK on Windows**

Anthropic's knowledge-work-plugins repository on GitHub contains a partner-built Zoom plugin for Claude, which helps plan, build and debug Zoom integrations. Its video-sdk skill has a Windows example called "Session Join Pattern". The example is a complete C++ program, `main.cpp`, that initializes the Zoom Video SDK and joins a session.

The pattern has four stages, which run in a fixed order:

1. **InitSDK** creates and initializes the SDK object.
2. **addListener** registers the delegate.
3. **joinSession** requests entry to the session with a JWT (JSON Web Token).
4. **onSessionJoin** is the callback that arrives once the session has been joined.

A delegate is the object that receives the SDK's callbacks. In this program it is `MyDelegate`, a class derived from `IZoomVideoSDKDelegate`. It is registered with `g_sdk->addListener(new MyDelegate())` before `joinSession` is called, where `g_sdk` is the program's global `IZoomVideoSDK*` pointer. The example warns that callbacks will be missed if the two calls are reversed.

Around these stages, `main()` supplies the Windows scaffolding. Its first call is `CoInitialize(NULL)`, because some SDK features require COM. It then loads `config.json`, initializes the SDK, joins, runs a message loop, cleans up and calls `CoUninitialize()`. The configuration keys are `jwt`, `session_name`, `password` (empty by default) and `user_name` ("Bot" by default).

The fourth stage depends on the message loop, which the example marks as critical: without it, SDK callbacks never fire. The loop drains pending messages with `PeekMessage(&msg, NULL, 0, 0, PM_REMOVE)`, passes each to `TranslateMessage` and `DispatchMessage`, and stops on `WM_QUIT`. It sleeps 10 milliseconds on each pass to avoid busy-waiting.